Before trusting rules that Claude generated from a policy, a trust-and-safety lead wants proof that no numbered clause was skipped. The Claude Cookbook guide "Content policy enforcement with Claude" checks this in Python against a golden ruleset, a hand-written compilation of the same policy. Each rule's `policy_ref` names its clause, so two set differences give the answer:

```python
g_refs = {r["policy_ref"] for r in golden["rules"]}
c_refs = {r.get("policy_ref") for r in compiled["rules"]}
missing = sorted(g_refs - c_refs)
extra = sorted(c_refs - g_refs)
```

The guide's run found none missing and none extra. The notebook then sets `active = golden`, so that its later results are reproducible from run to run. To run the remaining steps on the rules that Claude produced, swap in `compiled` as the active ruleset.